Level 1 of Anthropic's Claude Cowork maturity model, a five-level adoption ladder running from Level 0 to Level 4, is building something. Claude reads the user's files and connects to the user's tools in order to create something new, such as a deck, an email, a spreadsheet or a diagram. The example prompt that Anthropic gives for this level is "Here's the deal folder. Draft an investment memo."